Once an MCP tool is annotated as not modifying its environment, through `readOnlyHint: true`, two other annotations lose their meaning whatever values they hold. Both describe how a tool affects its environment, and the Model Context Protocol specification (2026-07-28) limits them to the case where `readOnlyHint` is `false`, which is its default. They are `destructiveHint` and `idempotentHint` of `ToolAnnotations`. Both hints apply in the object below.

```json
"annotations": {
  "readOnlyHint": false,
  "destructiveHint": false,
  "idempotentHint": true
}
```